# Waypoint Files in Step 4 of the Clinical Trial Protocol Skill

The clinical-trial-protocol skill, part of Anthropic's `anthropics/life-sciences` repository, keeps its working files in a `waypoints` folder. Step 4, which writes Sections 8-11 of the protocol, instructs Claude to read several of them, each for a different purpose.

The file `waypoints/intervention_metadata.json` tells Claude which template to follow. Its `protocol_template` field stores a path, either of the form `assets/[name].md` or one supplied by the user. A second field, `template_source`, records whether the template is `"directory"` or `"user_provided"`; it is meant for logging and debugging only. Claude reads the file at the stored path and concentrates on Sections 8-11.

Two Markdown files supply the protocol written so far: `waypoints/02_protocol_foundation.md` (Sections 1-5) and `waypoints/03_protocol_intervention.md` (Sections 6-7). Claude reads them before writing, chiefly for the study design, the endpoints, the population and the Schedule of Activities.

The file `waypoints/02_sample_size_calculation.json` is the output of the sample size calculator, and its use depends on the outcome of the current run. When the script succeeds, Claude extracts the endpoint type, the sample size per arm (`n_per_arm`), the total (`n_total`), the size adjusted for dropout and the input assumptions: effect_size and std_dev or p1/p2, along with alpha, power and dropout. When the calculation was not performed, a copy left over from an earlier run must be ignored. Claude substitutes the enrollment target taken from similar trials, states that the calculation was not performed wherever completion would otherwise be reported, and sets `sample_size_calculated` to false.